Mid-month, a small game studio adds a Premium seat to its Claude Team plan for a new writer. The lead of its character-dialogue tool refreshes the Claude Console expecting $100 USD more in API credits, and the balance hasn't moved.

Team plans pool the credits for all seats into one monthly balance: $20 USD per Standard seat and $100 USD per Premium seat. An added seat counts from the next billing month's credit. With two Standard and two Premium seats, the studio received $240 USD, and the third Premium seat makes next month's credit $340 USD.

Removals lag as well. A removed seat stays on the plan until the plan renews, and the credit might be lower after that. Whatever the seat count, the pool stays capped at $500 USD.